# Exercises with Answers: Error Codes in the Claude API SDKs

An *error code* is a specific label in a Claude API error response, such as `enforced_spend_limit_reached` for the monthly spend cap. The exercises assume the latest SDK versions.

**1. A Python handler has `except anthropic.APIStatusError` as its only branch. Where does a new branch for one error code go?**
Above it. Narrow cases precede broad ones; a code branch placed after the catch-all, or after a branch for an HTTP status, loses the error to the broader branch.

**2. Which codes can a given SDK method return?**
The method's doc comment names the class or constant for each. `ErrorDetails` in the API reference lists all codes. If a class isn't in the expected namespace, search the SDK source for its name, since namespaces can differ between codes.

**3. Name the spend cap code in each SDK.**
Python, TypeScript and Ruby share `EnforcedSpendLimitReachedError`, prefixed by `anthropic.`, `Anthropic.` and `Anthropic::` respectively. C# has `Anthropic.Models.AnthropicEnforcedSpendLimitReachedException`, PHP has `Anthropic\EnforcedSpendLimitReachedException` and Java has `com.anthropic.models.EnforcedSpendLimitReachedException`. Rust uses `ErrorCode::EnforcedSpendLimitReached`, and Go uses `anthropic.ErrorCodeEnforcedSpendLimitReached`.

**4. Which values printed below can be absent from an error response?**

```python
import anthropic

client = anthropic.Anthropic()

try:
    client.messages.create(
        model="claude-opus-5-6",
        max_tokens=1024,
        messages=[{"role": "user", "content": "Suggest a team name."}],
    )
except anthropic.APIStatusError as e:
    print(e.request_id, e.status_code, e.type, e.api_message)
    print(e.details, e.error_code)
```

The two on the second line. `e.details` holds `error.details` and `e.error_code` holds `error.details.error_code`, if the response has them. On the first line, `e.request_id` is the `request_id`, `e.status_code` is the HTTP status, `e.type` is `error.type` and `e.api_message` is `error.message`.